A support team that wants Claude to stay quiet in its escalations channel unless called on can limit it to tagged threads. In that mode an untagged escalation does not reach Claude; someone has to tag Claude in the thread. The way to get this in Claude Tag is to switch off Respond automatically for the channel. It stays off until a channel member, any of them, switches it on again.